The team behind a live sports-commentary app on Claude cares about delay. Its developer is about to make a Google Cloud key for Claude's data and has to pick a region and a protection level.

Customer-managed encryption keys (CMEK) with Google Cloud KMS accept a key in any Cloud KMS location, so no region is ruled out. For the lowest latency, the choices are `us-east5` or `us-central1`, which suits this team.

For protection level, Anthropic strongly recommends HSM (hardware security module) protection. Software protection is also possible.

With the gcloud CLI, the location is set when creating the key ring, the container for the key:

```bash
gcloud kms keyrings create <your-keyring-name> \
  --project=<your-project-id> \
  --location=us-east5
```

The key is then created with the same `--location` and with `--protection-level=hsm`. In the Google Cloud console, the matching option is **Protection level:** HSM.